A comics publisher's C# tool leaves the secret out of edits, on the theory that it's already stored. One edit, which widens a credential so Claude can use it for more of the print vendor's requests, returns `400`:

```text
auth: must include the secret in an update that lets the credential match more requests or changes another field of auth
```

The Claude Tag API (beta, Claude Enterprise organizations only) calls this `credential_auth_required`. Two kinds of update to a Bundle's credential need the secret supplied: one that makes the credential match more requests, and one that changes another field of `auth`. The fix is to send the same update again with the secret in `auth`, which C# and Go spell `Auth`. The tool should ask for the secret before submitting either kind of edit.